**Compared: What Each marketing-monday Step Hands to the Brief**

In Anthropic's Small Business plugin, the marketing-monday skill gathers three inputs and merges them into a one-page weekly growth brief. Each step has a handoff rule stating which part of its output reaches that page.

| Step | Carried into the brief | Kept out |
|---|---|---|
| `growth-pulse` | The single sentence explaining the period, the biggest funnel drop-off, any product carrying the whole trend | The full five-view dashboard |
| `review-reputation` | Themes and rating direction | Drafted replies, held as a separate approval queue |
| Competitor scan | Material changes only | Padding in a quiet week |

The `review-reputation` step produces more than it passes along. It reads public reviews, PayPal disputes, HubSpot tickets, complaint-language email threads, and pasted or exported reviews, and it returns three to five themes with verbatim quotes, reviews needing a reply, and customers who have gone quiet. Its approval rule survives the merge: the owner reads each reply before it posts publicly, one review at a time, because the brief is not blanket approval to answer for the owner. Win-back drafts also stay out, and the skill points to `/reactivate` if the quiet-customer list is worth working.

The competitor scan filters by materiality. A quiet week is reported as a quiet week, in three lines. Whatever does get reported must be dated, with observed facts labeled apart from inferences and no inference presented as an observation. Nothing acts on these findings; the owner decides on any price move or campaign.